A present `transparency_log_leaf_index` on a Compliance API Activity Feed event is not evidence that the event is committed to the Access Transparency transparency log (beta). The index works as a pointer, and the proof is a separate step: verify inclusion before relying on the event as committed. One anomaly deserves escalation, namely an index whose inclusion proof remains unavailable long after a checkpoint (a signed commitment to the log's entries) covering it should have been published.